**Q: I was about to write a regex to pull the model name out of the description text in Claude's cost report. Is there a cleaner way?**

Skip the regex. When you group the legacy Cost API endpoint `/v1/organizations/cost_report` by `description`, the response already includes parsed fields such as `model` and `inference_geo` (the data residency dimension, which reflects geographic routing). Add `group_by[]=description` to the query and read those fields directly.

This endpoint has two grouping options: description and workspace (`group_by[]=workspace_id`). You can send both in the same request. The legacy API is supported for Claude Console organizations. If you need more grouping and filtering dimensions, the Usage and Cost Analytics API, which is in beta, provides them.